**Length of each item in `path_patterns` (Claude Tag API)**

`path_patterns`, a list in a Claude Tag domain entry's `match` object, holds RE2 regular expressions that are compared with a request's decoded path. Every pattern must measure 1 to 1,024 bytes. The unit is bytes, so a length check should count bytes and not characters. When one pattern is empty or too long, the response is `400` with no error code. The Claude Tag API is a beta feature limited to Claude Enterprise organizations.